**Since Superclock works with my iPhone, I figure it can read my calendar or texts and plan alarms around them. Correct?**

That belief is mistaken. The Superclock plugin for Claude includes a skill called `superclock-cannot-do`, which lists what Superclock cannot do. Its stated purpose is "so an assistant says so instead of pretending." The skill is meant to be used when a person asks Superclock for things such as reading their texts, calendar, Health data or contacts, or picking the apps that a limit on app time counts. Those examples are not the complete list. What Superclock does cover, through its `superclock-alarms` skill, includes setting, changing and removing real iPhone alarms and starting and stopping timers.